A leaderboard of workspaces for a period, biggest at the top, is what Claude Platform's beta Usage and Cost Analytics API produces when you group by workspace and request no time slicing:

```
GET /v1/organizations/analytics/cost?starting_at=<start>&ending_at=<end>&group_by[]=workspace_id
```

Each workspace gets one row for the entire range, ranked largest first by `order_by`. Grouping on several dimensions gives one row per combination of values. The response has this shape because `time_bucket_width` was omitted, and no default width fills in for it.